Reading the access logs of a home-brewing recipe service, its developer sees that some authorization requests from Claude end with an extra parameter and others don't:

```text
https://auth.example.com/authorize?response_type=code&client_id=CLAUDE_CLIENT_ID&...&idp_hint=claude
```

The parameter `idp_hint=claude` belongs to signing in with Claude, which is in beta, and it records a choice the person made in Claude's dialog box while adding the connector. Clicking **Continue with Claude** adds it. Clicking **Use a different login** leaves it out. When it is present, Claude is asking the authorization server to sign the person in with Claude and to skip the service's own login form. When it is missing, the person made no such request. In the example, `CLAUDE_CLIENT_ID` stands for the client ID that the brewing service's server uses for Claude, not the client ID of its OAuth app in the Claude Console.